**Approver's checklist: a KMS policy change that touches Anthropic's access**

Suppose a change request tightens permissions in your key management service (KMS), and one affected key is a customer-managed encryption key (CMEK) attached to a Claude Platform workspace. Check these points before approving.

1. **Does the edit remove Anthropic's access?** Revoking access and disabling the key both move it from In use to Unavailable, the state in which requests fail.

2. **Is the verification window long enough?** The change can take up to 1 hour to apply, and requests in flight during that hour might still succeed. A smoke test that passes five minutes after deployment doesn't show that access survived.

3. **Is there a rollback step?** Restoring Anthropic's access, or re-enabling a disabled key, returns the key to In use and brings back access to the protected data.

4. **Does the rollback plan cover what stays lost?** Requests that failed while the key was off aren't retried, so someone must own resending them. Retention periods keep running during that time.

5. **Will anyone be told?** On the Claude API, organization webhooks (beta) can deliver one event after a key is disabled or access is removed, and another when the key works again. Some cases send no event, so silence isn't proof that the key is healthy.

6. **Does the request bundle anything permanent?** Disabling and revoking are reversible, and rotating key material leaves nothing to undo. Attaching a key and deleting its record in Claude can't be undone, and Anthropic can't reverse deletion of the key in the KMS. Give those steps a separate review.